**Telling an agent what a skill's commands depend on**

The environment in which an agent runs an Agent Skill may lack the tools the skill calls, so authors are advised against taking them for granted. A skill whose commands rely on Node.js, for instance, can say "Requires Node.js 18+" in its `SKILL.md` instruction file. When a requirement concerns the runtime level, it has a dedicated place in the skill's frontmatter, the field named `compatibility`.